**Q: Free-text image descriptions are no use to my code. What does LlamaIndex offer for getting typed fields out of a picture with Claude?**

Use LlamaIndex's multi-modal Pydantic program, `MultiModalLLMCompletionProgram`, paired with `AnthropicMultiModal`, the class that sends images to Claude. Pydantic is the Python library in which you declare the output schema as classes. The Claude Cookbook's "Multi-modal" notebook (March 8, 2024) applies this to stock trades in an email image:

```python
from llama_index.core.program import MultiModalLLMCompletionProgram
from llama_index.multi_modal_llms.anthropic import AnthropicMultiModal

anthropic_mm_llm = AnthropicMultiModal(max_tokens=300)
llm_program = MultiModalLLMCompletionProgram.from_defaults(
    output_cls=TickerList,
    image_documents=image_documents,
    prompt_template_str=prompt_template_str,
    multi_modal_llm=anthropic_mm_llm,
    verbose=True,
)
response = llm_program()
```

`TickerList` is the notebook's Pydantic class with `fund` and `tickers` fields, `image_documents` is the loaded `ark_email_sample.png`, and `prompt_template_str` is the instruction text asking for the stock information as JSON.